# Worked example: a price counter with a schedule request attached

A customer replies to a quote with this message, an example taken from the `quote-build` skill in Anthropic's Claude for Manufacturing plugin:

> "Can you do $3.80? And we'd need the first article two weeks earlier."

The skill's `revisions.md` reference directs Claude's handling of it as follows.

First, no new quote is opened. A counter is handled by revising the existing quote in place and preserving a change record, the per-revision log of what was asked and what changed.

Next, the message is split in two. It sounds like a price negotiation, but the earlier first article is a scope change, and the skill warns that customers frequently bundle the two. Claude prices the scope change as a scope change and shows it as its own line in the revision. The estimator then decides whether it is a concession or a new requirement. Absorbing it silently, the skill says, is how margin disappears without anyone being able to point at where.

Suppose instead the customer had asked only for $3.80 and the estimator agreed. That is a price drop with no change in scope, so margin moved, and the change record states this explicitly with the before and after. The lower price is not presented as though a cost had changed. The estimator needs the margin line to judge how much room is left before the next round, and a manager needs it to know what the job is actually worth.

Finally, anything refused is logged. Had the customer also asked for 60-day terms and not received them, that would be recorded, since the customer will ask again on the next order and the estimator should walk in knowing that.